With context editing, the Claude API selectively clears content such as tool results or thinking blocks from a conversation, and it makes those edits before the prompt reaches Claude. The copy of the conversation held by the application is left full and unmodified, and it does not have to be synchronized with the edited version. The feature is available on all supported Claude models. It is in beta and is enabled with the header `context-management-2025-06-27`.